# Code review: a build server's first Claude Code managed settings file

**Goal of the change.** A team reaches a build server through Claude Desktop SSH sessions, which run Claude Code on that server. The organization delivers server-managed settings and wants to refuse sessions that don't load them. The server has no mobile device management (MDM) policy for Claude Code and no managed settings file yet, so the change adds the file:

```json
{
  "forceRemoteSettingsRefresh": true
}
```

**Comment 1: location.** The file is the right place here. A machine with a Claude Code MDM policy would take the keys in that policy.

**Comment 2: a second key is missing.** `forceRemoteSettingsRefresh` refuses a session when Claude Code can't fetch your settings. Sessions that use another provider, such as Amazon Bedrock, don't fetch them, so add `allowedProviders` with `["anthropic"]`.

**Comment 3: proxy order.** If the server needs a proxy, set it up for Claude Code before deploying, or no session can start there.

**Comment 4: Desktop's limits.** These are the machine's first managed settings, so limits from Claude Desktop's own policies can stop applying in Claude Code unless `parentSettingsBehavior` is `"merge"`. In sessions governed by server-managed settings, Claude Code reads that key from those settings alone, so this file doesn't cover such sessions.

**Revised file:**

```json
{
  "forceRemoteSettingsRefresh": true,
  "allowedProviders": ["anthropic"],
  "parentSettingsBehavior": "merge"
}
```

**Limits of the result.** The two refusal keys also apply to anyone who runs Claude Code in a terminal on the server. Sessions can still start if they use credentials that don't fetch your settings.